The JSON serializer in a gym-membership backend writes every unset option as `null`. Since an optional tool setting was added to the request object, creating agent sessions for the basic plan fails with a 400. The offending fragment is:

```json
{"async_tools": null}
```

Claude Managed Agents (beta, header `managed-agents-2026-04-01`) doesn't accept `null` for `async_tools`, the field that sets async tools when a session is created. A session without async tools can be requested in two ways: drop the field from the body, or give it an explicit value:

```json
{"async_tools": {"type": "disabled"}}
```

The developer can either make the serializer skip the unset field or send the explicit form for basic-plan sessions. In both cases the response has `{"type": "disabled"}`, so code that reads the setting back should expect that object even when the request omitted the field.